**One of my rows went yellow, but I don't think Claude asked me a question. Why would it be waiting on me?**

Yellow in Claude Code's agent view (`claude agents`, research preview) is the Needs input state, and a question is only one of its causes. The state covers anything that only you can provide: an answer to a question, a permission decision, or another prompt directed at you. Two examples of that last kind are a sandbox prompt asking to allow a network host and a request for input from an MCP server.

An unattended background session is also held in Needs input by a command that requires an attached terminal, such as `/install-github-app` or the `/mcp` settings list. To attach, press `Enter` or `→` on the row.